At a print shop, a manager okays the agent's request to order 500 posters, and the C# code starts the press on the line after sending that okay. Sending is too early a trigger.

In Claude Managed Agents (beta), a confirmation for a custom tool call (a tool the client runs itself) may be queued, and a queued one can still be dropped. Park the approved call in a dictionary keyed by call ID. Run it once the stream echoes a `BetaManagedAgentsUserToolConfirmationEvent` whose `ProcessedAt` is not null and whose `Result` is `"allow"`:

```csharp
Dictionary<string, BetaManagedAgentsAgentCustomToolUseEvent> approved = [];

// On approval, before sending the confirmation:
approved[call.ID] = call;

// In the switch on e.Value:
case BetaManagedAgentsUserToolConfirmationEvent echo when echo.ProcessedAt != null:
    if (approved.Remove(echo.ToolUseID, out var confirmed) && echo.Result == "allow") await Run(confirmed);
    break;
```

`Run` is the shop's helper that executes the tool and sends its result.